**Integration sandboxing**

Integration sandboxing means testing a new MCP (Model Context Protocol) server in an isolated environment before it is deployed to production. Anthropic recommends the practice in "Scaling agentic coding across your organization", among its advice on managing MCP servers for Claude Code. During the test, the team monitors data flow, API calls and security behavior. The aim is to identify potential risks before they affect the main codebase.